Priya maintains the endpoint that hands each employee of a logistics firm their Claude Desktop settings at sign-in. After a template change, one setting went out with the wrong type, and she wants to know what the app made of it.

Her endpoint is a bootstrap server: an HTTPS service that authenticates each user and returns that user's configuration as JSON. When a key in the response has an invalid value, such as a value of the wrong type, Claude Desktop can apply a restrictive value in its place. An invalid `isLocalDevMcpEnabled`, for instance, counts as `false`. A typo can therefore switch a restriction on.

Blank values follow a different rule. A `null` or an empty string counts as unset, not as invalid. If Priya's template emits `null` for a field with no data, Claude Desktop handles that key as if it were never set.